A consultant who presents to clients most of the day has a dozen timed prompts, and their pop-ups keep appearing on her shared screen. She doesn't want to silence the whole app, because she relies on its other alerts.

Claude Desktop on third-party (3P) has a dedicated switch for this in version 20.10192.0 or later. She opens **Settings**, goes to **Notifications**, and turns off **Scheduled tasks**. That stops only the desktop notifications about scheduled tasks, which the app sends when a run finishes, fails, waits for the user, or can't start.

She gives something up by doing so. From the same version, the notification about a finished run can show a line in which Claude says what it found. The switch also silences notifications about failed and waiting runs, whose status she can still read on the **Scheduled** page.